A request header value on a Claude connector listing has two possible origins, the developer or the person adding the connector, and Anthropic is never the origin. The developer decides header by header. One value typed into the developer portal can serve all organizations, or everyone who adds the connector can be asked for a value of their own. A listing that uses a URL pattern for per-customer server URLs can't take the shared option. The setting is the **Anthropic holds one shared value** checkbox: selected for one shared value, unchecked for individual values.